**Decision guide: using a pre-release Claude feature for regular work**

Before relying on a Claude feature that is not yet generally available, look at its label and match it to your purpose.

**If you want to use the feature regularly,** beta is the label that fits. Anthropic applies it to Claude features that are further along in development than research previews and stable enough for regular use. Refinement continues during beta, guided by what Anthropic learns from people using the feature.

**If you want an early view of an idea,** a research preview serves that purpose. It is a first look at something Anthropic is exploring, at an earlier point in development than beta. Significant change before general availability is more likely here, which makes it a weaker foundation for a routine that must stay the same.

**If you need consistent performance and reliability,** weigh both labels with care. Generally available Claude features have received a level of polish that beta and research preview features have not, so both qualities may vary.

**If changes to the experience would be costly for you,** plan for them under either label. Anthropic keeps iterating on beta and research preview features, responding to usage and to what users say.